Quarter-end cost cutting has reached a car-wash franchise's shift-swap assistant. Its Amazon S3 bucket is no longer attached to any Claude workspace, and the finance lead wants the bucket and its permissions gone by Friday.

The developer should hold off. After the last detach, a customer-owned bucket under Enterprise Frontier Safeguards (EFS, in beta) has the status `draining`. Both the bucket and Anthropic's access to it have to remain until the delete of its External Storage, Anthropic's record of the bucket, has finished.

Not every organization can perform that delete. On Claude Platform on AWS it isn't possible once a workspace has used the bucket, and on Claude Platform it requires Anthropic's records to show that the organization uses Claude for internal tools alone. An organization that can't delete should talk to its Anthropic account team before removing Anthropic's access.